An egress address left off your organization's IP allowlist can block an MCP tunnel client in Claude Enterprise, and an Owner is the person who adds it. A forward proxy can block the client in two further ways: by refusing WebSocket upgrades, or by enforcing a Tenant Restrictions list that omits the tunnel's organization. Review each restriction that your organization uses whenever the tunnel client's log shows `HTTP 403 Forbidden`.